A museum audio-guide company has services in several languages, all calling Claude Models on Google Cloud (Google managed). It wants each request attributed to the museum that triggered it, and the platform engineer needs to know which client every service should use.

Attribution comes from user profiles, whose IDs identify end customers on requests. For this, each service should run the latest version of the SDK client for Claude Models on Google Cloud (Google managed). The client is created with `AnthropicVertex`, and these languages have their own names for it:

| Language | Created with |
|---|---|
| C# | `AnthropicVertexClient` |
| Go | `vertex.WithGoogleAuth()` |
| Java | `VertexBackend` |
| PHP | `Anthropic\Vertex\Client` |
| Ruby | `Anthropic::VertexClient` |
| Rust | `vertex::Client` |

Once a service passes the museum's ID in the client's user profile argument, the client sends it in the `anthropic-user-profile-id` header.